Order matters when you link an Azure subscription to an Anthropic organization. One piece of work in Azure comes ahead of the steps in the Verification Portal, and it has to be done in the very subscription whose ID you'll enter. That earlier task is deploying a Claude model in Microsoft Foundry.